Open the address of a self-hosted Claude Managed Agents server in a browser and there is a webpage for people to work in. They authenticate through the identity provider of the organization running the server, and once signed in they can create agents and run sessions. This page is one of the components of self-hosted Claude Managed Agents, alongside the server, database, workers, and admin CLI, and it is known as the console on your server.